After adding a small logging wrapper, a developer notices that her weather-alert agent is now offered browser actions her code was never written to handle.

The wrapper is an override of `execute` on her driver for the beta browser toolset in Anthropic's Python SDK; TypeScript works identically. Ordinarily, a member (a browser action) that the driver doesn't implement is sent to the API as disabled. Overriding `execute` changes that: the SDK counts every member as implemented and offers Claude each one that's on by default, whether or not the driver can serve it.

She turns the extras off with `configs` before using the driver:

```python
browser = LoggedBrowser(
    backend, configs={"zoom": {"enabled": False}, "new_tab": {"enabled": False}}
)
```

`LoggedBrowser` is her subclass with the override. The two names are examples; her list needs every on-by-default member that her driver lacks.